**Q: AWS already trusts big identity providers like Microsoft, so I can drop the thumbprint when I create the OIDC provider for the Claude Office add-in, right?**

You can't drop it. According to the claude-for-msft-365-install setup guide, AWS does validate major identity providers through its own trust store, but `aws iam create-open-id-connect-provider` still requires the thumbprint, and the parameter can't be omitted. The guide gets the SHA-1 fingerprint of the certificate for `login.microsoftonline.com` by piping `openssl s_client` to `openssl x509 -fingerprint -sha1`:

```bash
THUMBPRINT=$(openssl s_client -servername login.microsoftonline.com \
  -connect login.microsoftonline.com:443 </dev/null 2>/dev/null \
 | openssl x509 -fingerprint -sha1 -noout | cut -d= -f2 | tr -d ':')
```

The value is then passed to the command as `--thumbprint-list "${THUMBPRINT}"`.